**Worked example: reporting a bug in the Bedrock prompt engineering tutorial**

Suppose a learner is working through the Amazon Bedrock edition of Anthropic's Prompt Engineering Interactive Tutorial, from the anthropics/courses GitHub repository, and an example in one lesson fails to run. The edition's CONTRIBUTING.md shapes what the learner does next.

The first question is whether the problem could be a security issue. A potential security issue goes to AWS/Amazon Security through the vulnerability reporting page at http://aws.amazon.com/security/vulnerability-reporting/, and the guidelines ask that no public GitHub issue be created for it. In this case the failure is an ordinary bug, so it belongs in the GitHub issue tracker, which the project uses for both bug reports and feature suggestions.

Next comes a search for duplicates. The learner reads the existing open issues and also the recently closed ones to see whether somebody else has reported the failure. Finding nothing, the learner starts a new issue.

The guidelines ask for as much information as the reporter can give and call four kinds of detail "incredibly useful." The learner supplies each one:

- **A reproducible test case or series of steps.** The report lists what was run, in order, up to the failure.
- **The version of the project's code being used.** The report identifies which version the learner has.
- **Any modifications relevant to the bug.** The learner had edited the example before it failed and describes that edit.
- **Anything unusual about the environment or deployment.** The report notes any way the learner's setup is out of the ordinary.